After a drone-survey planning agent uploaded a route over the wrong field, its makers decide that the upload tool must go and that the agent must ask the pilot before finalizing any route. Dozens of planning sessions are open, and they cannot wait.

Rewriting `tools` or `system` would be an edit under preserved thinking on the Claude API, whose prefix check requires the conversation before each replayed `thinking` block to be unchanged. Safety changes reach running conversations by appending instead. Add a `tool_removal` block for the upload tool, and add a mid-conversation system message carrying the confirm-first instruction. The `system` and `tools` of each session stay as in its last successful request, while new sessions start with the new versions.

Appending does not fit a secret, injected text or personal data that must be deleted; that content is removed along with all thinking blocks.